When one end-of-session script in Claude Code needs longer than 1.5 seconds while the others don't, set `timeout` in that `SessionEnd` hook's configuration. The shared budget for these hooks then grows to the largest such value across the settings files, with a ceiling of 60 seconds. Neighboring hooks that lack a `timeout` stay at 1.5 seconds even under the larger budget. A plugin's hook is an exception: a timeout declared there leaves the overall budget unchanged.